Why does the tool server connect while a download from the sandbox fails? A developer of an architecture firm's drafting assistant had allowed `tools.example.com` and assumed the materials catalog at `catalog.example.com` should go in the same list.

Self-hosted Claude Managed Agents keeps two separate hostname allowlists for two kinds of traffic. `mcp.allowed_hostnames` names the MCP servers that the server itself can connect to, and when it is unset the server connects to none. `egress.allowed_hostnames` names the public hosts that sandboxes can reach through the egress gateway, the proxy for their outbound requests.

So the tool host belongs in the MCP list, and the catalog host, which sandbox code calls, belongs in the egress list. Both lists match exact hostnames, and neither has a default. The egress list may be set only with `egress.gateway_enabled: true`, or the server doesn't start.